Spend fell ~73% on tau2-bench retail, with the pass rate unchanged, once ~93% of the prompt turned out to be cacheable. LegalBench saw a ~67% cost reduction from three changes together: caching part of the prompt, low effort, and the Batch API. There, thinking tokens went down ~84% while accuracy shifted by under a point. Anthropic reported both results among four public benchmarks, each starting from Opus 5.5, on which it ran the Claude Code command `/claude-api cost-optimize`.